Missing both `node` and `bun` does not justify writing custom HTML for a Claude app's eval results, and it does not justify pasting raw JSON either. In that situation the claude-api skill's workflow computes a markdown table from the rows in `results.jsonl` and supplies the paths to the trace files alongside it. On any machine where one of the two runtimes is present, a report builder runs and the user is shown its output, `report.html`.